**User-experience and security reasons in SEP-2260**

SEP-2260 (2026-02-16) gives two reasons, beyond simpler transports, for associating Model Context Protocol (MCP) server requests with client requests. Users understand that sampling or elicitation happens because they initiated an action, not spontaneously. The security surface also shrinks, since the client has context for the scope in which the requested information will be used and can make a better informed decision about providing it.